**Reacting to a new working directory in Claude Code**

Partway through a Claude Code session, another working directory can be registered, either by running `/add-dir` or by sending the `register_repo_root` control request from the SDK. Since version 2.1.219, both routes fire a hook once the registration has happened, which gives hook authors a point at which to respond. That hook is called `DirectoryAdded`.